**Q: We're getting low on credits in Claude for government. I own our organization, so do I just get in touch with Anthropic to top up?**

Go to your tenant administrators instead. In Claude for government, funding for a billing account (the pool that pays for one or more organizations in your tenant) is arranged with Anthropic by the tenant administrators. Anthropic then adds the credit to the account. As an organization owner, you contact your tenant administrators when you need more credits. They're also the right people for questions about spend caps: the caps on your organization are set by your tenant administrator, and although you can view them on the Billing page, you can't change them there.